`remoteFileDownloads`, when unset or empty, acts as `limited` if Claude Desktop finds a sign of an administrator or can't check. The signs are:

* A Claude Desktop profile or policy in a managed location, even per-user, with any keys
* Configuration from a bootstrap server or the Enterprise Admin Console
* A file, profile, or policy in a Claude Code policy location on the device
* A `SOFTWARE\Policies\Claude` or `SOFTWARE\Policies\ClaudeCode` registry key in `HKLM` or `HKCU`, or the directory for Claude Code's `managed-settings.json`, even if empty

Server-managed settings, managed settings on the SSH host or in the WSL distribution, and MDM enrollment alone don't count.